# Decision guide: Illustrative Mathematics in `k12-lesson-differentiation`

The `k12-lesson-differentiation` skill, which builds tiered versions of a lesson, can pull Illustrative Mathematics (IM) lesson materials from the Learning Commons Knowledge Graph. These questions decide whether and how it has Claude do so.

**Has the teacher confirmed IM as the curriculum?** If not, there is no IM lookup, and a terminology check applies. Claude must clear its working notes of "Illustrative Mathematics," "IM," any MLR name (MLR 1–8), "Compare and Connect," "Stronger and Clearer Each Time," and any IM lesson or activity title. None of this language may reach the teacher in a tier document, the teacher plan or chat.

**If IM is confirmed, how did the lesson arrive?** An uploaded or linked lesson (Scenarios B or B2) already supplies its content, so the lookup is skipped. It runs only when the teacher named the lesson (Scenario B3), through `find_curriculum_lessons` with `author="Illustrative Mathematics"`.

**Was the lesson named by position or by title?**
- For a position such as "Grade 6, Unit 2, Lesson 3", expand abbreviations and use `ordinalName="Grade N, Unit N, Lesson N"`.
- For a title, use `lessonName="<content words from the title>"`, without grade, unit or lesson numbers.

**Did several candidates come back?** Claude shows the teacher `fullOrdinalName` and `lessonName` and waits for confirmation. It then calls:

```
find_materials_for_lesson(lessonIdentifier, materialSource=["lesson", "activity"])
```

Three things are drawn from the result: activity names and their sequence, problem types and unknown positions addressed, and discourse moves. They anchor the tier tasks in the lesson's real structure, and student-facing text is not reproduced verbatim.